# Troubleshooting: Claude strict tool calls vanish or arrive incomplete

**Applies to:** Claude API strict tool use (`strict: true` on a tool) on models later than Claude 5.5, when the response stops with `schema_enforcement_failed`. That stop reason signals output that doesn't match its schema.

**Symptom: fewer tool calls than expected.** A strict call that doesn't match its schema is omitted, together with the calls that follow it. Earlier calls can remain, so the response can look like a partial plan.

**Symptom: a streamed block never closes.** The block for the failed call can stay open on a stream. In the Python and TypeScript SDKs, a stream helper's final message can therefore end with a `tool_use` block whose `input` is incomplete.

**Symptom: the tool runner executes nothing.** With some exceptions, the tool runner in the Python and TypeScript SDKs doesn't run the calls that stay in the response. When an output format is set, it can raise the same error as `client.messages.parse()`.

**Symptom: `parsed_output` is empty.** The Python and TypeScript helpers set it to `null` (Python `None`) when `content` has no `text` block. Read the stop reason first.

**Symptom: a message thread stream ends with an `error` event.** On message threads, this is how a stream ends once it has sent part of a strict tool call.

**Fix.** Discard the whole response. Don't run any of its tool calls, including the earlier ones that stayed, and keep it out of your conversation history. On message threads the failed response can stay in the thread, so start a new thread without it.